An organization that fixes its MCP server set with `managed-mcp.json` may still want users to have the claude.ai connectors Claude Code fetches on its own. Administrators get both by setting `allowAllClaudeAiMcps` in a managed settings source; other settings scopes ignore it. The setting doesn't restore a cloud session's connectors when `managed-mcp.json` is present on the host that runs that session.